As a component of the Admin API, the Claude Code Analytics API authenticates callers with a Console Admin API key, whose format is `sk-ant-admin01-...`. Creating that key is the job of an organization admin, who does it on the Admin keys page of the Claude Console at https://platform.claude.com/keys/admin-keys. The key has a firm limit: it cannot call the Claude Enterprise Analytics API, Anthropic's other product analytics API.